To have Claude Haiku 4.5 control a desktop with the computer use tool, you must opt in to beta functionality, since the tool has beta status for this model. Claude Haiku 4.5 pairs with the `computer_20250124` tool version, and each Messages API request needs the matching beta header. Its value differs from the `computer-use-2025-11-24` header that Claude Opus 4.7 requires: for Claude Haiku 4.5, send `computer-use-2025-01-24`.